**Q: I run a platform team. Once DoorDash was shipping far more code, what started to strain downstream?**

Merging, pipelines and review, according to DoorDash co-founder and CTO Andy Fang in Anthropic's Office Hours interview with Claude Code creator Boris Cherny. With so much code being shipped, he said, people started complaining about how long it takes for code to get merged. Many processes in CI/CD (continuous integration and delivery) needed to be reimagined or overhauled. DoorDash invested in AI code review agents to make reviewing easier for people, but Fang noted a side effect: given the volume of code, people were "kind of just rubber stamping" reviews based on whatever the agent told them.